# Decision Guide: Choosing a Way to Shorten the Month-End Close

The close-management skill in the finance plugin of Anthropic's knowledge-work-plugins repository lists five ways to shorten a close. The guide below pairs each with a kind of delay.

- **Routine entries take too long.** Automate Level 1 entries such as depreciation, prepaid amortization and standard accruals. Level 1 is the no-dependency tier of the skill's five-level dependency map, and its tasks can start immediately at T+1, the first business day after month-end.
- **Reconciliation piles up after month-end.** Pre-reconcile accounts during the month, which the skill calls continuous reconciliation.
- **Unrelated reconciliations wait in line.** Parallel-process those that are independent.
- **Submissions arrive late.** Set clear deadlines with consequences for late submissions.
- **Reconciliation preparation is slow.** Use standardized templates to reduce prep time.

**Groundwork before month-end.** The skill's checklist has a pre-close phase in the last 2-3 business days of the month. Contributors receive the close calendar and deadline reminders, and a preliminary bank reconciliation handles all but last-day activity. The team confirms cut-off procedures with accounts payable, accounts receivable, payroll and treasury. It verifies that sub-systems (ERP, payroll, banking) are processing normally, reviews open purchase orders for accrual needs, checks the payroll schedule against the close timeline, and collects information on known unusual transactions.

**Looking for improvements afterward.** The last checklist item on T+5, the final close day, is a close retrospective to identify process improvements. The other T+5 tasks are posting final adjustments from management review, finalizing the financial statements as the hard close, locking the period in the ERP/GL system, distributing the financial reporting package to stakeholders and updating forecasts from actual results.